**Q: Claude Code has thrown three different 400 errors at me this week: "due to tool use concurrency issues", "orphaned tool_result" and "duplicate tool_use ID". Are these separate bugs?**

They are one problem with several wordings. In Claude Code, all of these messages mean that the conversation history reached the API in an inconsistent state:

```text
API Error: 400 due to tool use concurrency issues. Run /rewind to recover the conversation.
API Error: 400 orphaned tool_result in conversation history. Run /rewind to recover the conversation.
API Error: 400 duplicate tool_use ID in conversation history. Run /rewind to recover the conversation.
API Error: 400 ... unexpected `tool_use_id` found in `tool_result` blocks
API Error: 400 ... thinking blocks ... cannot be modified
```

In each case, the order of `tool_use`, `tool_result` and `thinking` blocks in the history has stopped matching what the API expects. Treat them as a single condition when you troubleshoot.